**Gotchas sections (Agent Skills)**

A gotchas section is a list of environment-specific facts that defy reasonable assumptions, and in many Agent Skills it is the highest-value content. Each entry is a concrete correction to a mistake that the agent will make unless it is told otherwise. General advice such as "handle errors appropriately" does not count as a gotcha. A note that a `users` table uses soft deletes, so queries must filter out deleted rows, does count.